**Agreeing on a ceiling before the rounds begin**

A user asks what improving their Claude API app against its eval will cost in total. Say real usage data puts one pass at one rep at $3, and the plan is five rounds at two reps. The baseline makes six runs, so the estimate is 6 × 2 × $3 = $36. The user sees that figure and names a total spend they accept. This is the total loop cost, written generally as `(N + 1) × R × $X` for N rounds, R reps and $X per pass.